A Claude Messages API response that uses the beta advisor tool may contain the block below. It means the executor model tried to consult its advisor model more often in one turn than allowed. The executor keeps working on the task with no further guidance. The limit comes from the tool definition's integer `max_uses` parameter; leaving that parameter out places no cap on advisor calls.

```json
{
  "type": "advisor_tool_result",
  "tool_use_id": "srvtoolu_abc123",
  "content": {
    "type": "advisor_tool_result_error",
    "error_code": "max_uses_exceeded"
  }
}
```